**Q: A customer ran plenty of traffic last week, yet the cost endpoint gives their profile an `amount` of 0. Is the report broken?**

Probably not. Under Linked billing, part of the Claude Platform OAuth beta, the cost endpoint of the Usage and Cost Analytics API fills its two fields according to who pays:

* **The customer pays:** `amount` is 0, and `list_amount` holds the request's list price.
* **You pay:** `amount` holds the request's cost, and `list_amount` again holds its list price.

For requests billed to you, `amount` is the same measure as **Your spend** in the Claude Console. Check `list_amount` on that profile's row: a value above 0 beside an `amount` of 0 usually means that the customer paid for all of it.